An Android app that cannot join a Zoom Video SDK session, or whose token turns out to be invalid, should first have that token examined. Did the backend issue it using the right Video SDK key and secret? Are the session name, the role claims and the expiration window what they should be? These questions come from the Zoom plugin, a partner-built Claude plugin in the `anthropics/knowledge-work-plugins` repository, whose Android common-issues guide files them under the heading "Token invalid / join fails".